# Migration guide: from the on-device model to Claude

An app that already uses Apple's Foundation Models framework can move a session to Claude by changing its `model:` argument to a `ClaudeLanguageModel` from Claude for Foundation Models. The Swift package is in beta and requires an OS 27 beta with Xcode 27 (beta).

**Keep your `Tool` types.** They remain in the session's `tools:` array, and the framework still runs them on the device when Claude asks. Web search, web fetch and code execution are a new category: server tools, listed in `serverTools:` on the model and executed on Anthropic's infrastructure in one round trip.

**Keep your `@Generable` types.** A call such as `try await session.respond(to: prompt, generating: Trip.self)` returns a `Trip` in `response.content` by way of structured outputs. Compiled-in constants such as `.sonnet5` all support it. With a model that lacks the capability, expect a thrown `LanguageModelError.unsupportedGenerationGuide`, never a silent downgrade.

**Keep your image code.** Image content goes through the framework's standard session API, and the package translates it into the Claude API's format. Models whose capabilities include image input declare the framework's vision capability.

**Extend your error handling.** Requests now cross the network, so use three clauses:

```swift
do {
  let response = try await session.respond(to: prompt)
  print(response.content)
} catch ClaudeError.missingCredential {
  // Ask for a Developer API key.
} catch let error as LanguageModelError {
  // Rate limits, timeouts, guardrails, .contextSizeExceeded, decoding.
} catch {
  // Remaining ClaudeError cases, other API errors, transport errors.
}
```

**Retain the old model as a fallback.** HTTP 429 (rate limit) and HTTP 529 (overloaded) both arrive as `LanguageModelError.rateLimited`. Common responses are to answer that turn with `SystemLanguageModel`, Apple's on-device model, to queue the request, or to offer a retry control.